**Do quick questions count against my limits, or only the big Cowork tasks?**

*I assumed that chatting was basically free and only the long agent-style jobs were metered. Now that both happen in one conversation, which part counts?*

Both count. In the unified Claude experience, where chat and Claude Cowork share a single conversation, everything you do with Claude counts toward your plan's usage limits. That includes a one-line question as well as multi-step work such as research, a report, a spreadsheet, or a presentation. What differs is the amount: longer tasks that search the web, run code, or create files generally use more than a quick question. Your current usage is shown in **Settings > Usage**.